**Worked example: pricing one hour of Claude Managed Agents on Claude Opus 5.6**

A coding session in Claude Managed Agents is in `running` status for one hour on Claude Opus 5.6. It consumes 50,000 input tokens and 15,000 output tokens. Session tokens are billed at the model's standard rates, which for Claude Opus 5.6 are $4 per million input tokens (MTok) and $20 per million output tokens. Runtime is added at $0.08 USD per session-hour.

| Item | Arithmetic | Cost (USD) |
| --- | --- | --- |
| Input | 50,000 × $4 / 1,000,000 | $0.20 |
| Output | 15,000 × $20 / 1,000,000 | $0.30 |
| Runtime | 1.0 × $0.08 | $0.08 |
| Total | | $0.58 |

Next, suppose that prompt caching is active and that 40,000 of the input tokens are read from the cache. Caching multipliers hold in a session just as they do outside one. On Claude Opus 5.6 a cache read costs 0.05 times the input rate. Other models price cache reads differently, so the multiplier must be looked up for the model in use.

| Item | Arithmetic | Cost (USD) |
| --- | --- | --- |
| Uncached input | 10,000 × $4 / 1,000,000 | $0.04 |
| Cache reads | 40,000 × $4 × 0.05 / 1,000,000 | $0.008 |
| Output | 15,000 × $20 / 1,000,000 | $0.30 |
| Runtime | 1.0 × $0.08 | $0.08 |
| Total | | $0.428 |

Neither table has a row for container-hours, because session runtime replaces the code execution tool's container-hour billing in Claude Managed Agents. A session that triggered web searches would need one more row, priced at the standard $10 USD per 1,000 searches.